**How to diagnose four Claude Code surprises in your first weeks**

**A task works interactively but not under `claude -p`.** The `-p` flag runs Claude Code non-interactively, and that mode differs in two ways. MCP servers, which link Claude Code to external tools, cannot prompt you if they depend on OAuth. Approvals given in an interactive session are also not carried over. For scripts and CI, favor API-key auth with `ANTHROPIC_API_KEY` and MCP servers whose tokens come from environment variables.

**A wildcard permission rule never matches.** Work up to the pattern in stages:

1. Approve the commands interactively.
2. Check what was written to settings.
3. Generalize from those entries.

Approvals last only for the current session by default; picking "always allow" at the prompt makes one persist.

**Claude Code crawls on WSL.** Look at where the project lives. A path beginning with `/mnt/c/` means Windows files are being read through that mount, which is a known penalty. Move the repository under `~/` in the WSL filesystem for a dramatic gain in speed.

**Context runs out before the job is done.** Run `/compact` to summarize the earlier conversation and recover space. Run `/clear` when you would rather start fresh; CLAUDE.md, the project's instruction file, and your settings remain loaded. To plan for this on a long task, divide it into phases and issue `/clear` between them.